**Our contract fixes which model we use. Will a latency pass try to swap it anyway?**

*A smaller one might be quicker, so I'm nervous about letting `/claude-api latency-optimize` loose on the repo.*

By default it leaves the model alone. In latency optimization of a Claude API application, anything that looks owned or pinned stays as it is, and a model pinned by contract is a standard example, along with a prompt that someone owns.

The workflow treats this as an assumption and tells you about it: the untouched item is named alongside the first change it proposes, so you can see what was held fixed. It asks about the item only if the code makes the assumption doubtful.